A freelance web developer wants Claude Code in her terminal to connect to her editor on its own. She reads through `~/.claude/settings.json` and her project's `.claude/settings.json` looking for where such an option belongs, and neither file turns out to be the right home for it.

Claude Code reads most of its keys from settings files, but it keeps a short group of keys in a different file, `~/.claude.json`. The Claude Code settings reference lists both kinds and marks the second group with the scope `Global config`. The key she needs, `autoConnectIde`, is one of those `Global config` keys, so it lives in `~/.claude.json`. The names are easy to confuse: `~/.claude.json` is a file directly in her home directory, while `~/.claude/settings.json` is the user settings file inside the `.claude` folder.